**Decision guide: choosing a period type for /financial-statements**

The `/financial-statements` command comes from the financial-statements skill in the finance plugin of Anthropic's knowledge-work-plugins repository. Its syntax is `/financial-statements <period-type> <period>`, and the first argument decides which comparisons appear on the P&L (profit and loss statement).

*Is this the right skill?* It is intended for preparing a monthly or quarterly P&L, for a close in which material variances need flagging, for comparing actuals to budget, for a financial summary going to leadership, and for looking up GAAP (generally accepted accounting principles) presentation requirements and period-end adjustments.

*Which period type fits?*

| If you need | Choose | Compared against |
|---|---|---|
| One month | `monthly` | Prior month and prior-year month |
| One quarter | `quarterly` | Prior quarter and prior-year quarter |
| A full year | `annual` | Prior year |
| The year so far | `ytd` | Prior-year YTD |

The `monthly` and `quarterly` types each carry two comparisons, while `annual` and `ytd` each carry one.

*How is the period written?* The second argument names the period to report. The skill's examples are `2024-12`, `2024-Q4` and `2024`, so a full-year statement is requested as:

```
/financial-statements annual 2024
```

*What if you want a balance sheet or cash flow statement?* The guided workflow is written around the income statement. Balance sheet and cash flow formats are provided as supporting reference material, alongside the GAAP presentation requirements (ASC 220/210/230) and common period-end adjustments.

Whichever type is chosen, the output is not financial advice and should be reviewed by qualified financial professionals before use in reporting or filings.